The office manager of a dental practice group wants to hand Cowork a task that involves patient files. It works on her Claude Enterprise account, even with Claude Fable 5, so she assumes it is approved. Whether Anthropic's Business Associate Agreement (BAA) covers it depends on one condition. Cowork in Claude Desktop is an Eligible Service, a configuration covered under the BAA, only on a HIPAA-ready Enterprise plan with the HIPAA configuration applied to Claude Code (local mode) and Cowork (local mode). Without that configuration, Cowork can still use Covered Models such as Claude Fable 5, which require 30-day data retention, but she must not use it with protected health information (PHI). Cowork in the cloud is not an alternative: the BAA doesn't cover it, and it isn't available once the HIPAA configuration is applied.